An answer that Claude finished on its own is ready to use, with one caveat. Applications using async tools in the Messages API may have replied to a tool call with `status: "running"`, and that call can still be in progress after the turn ends, so its result must be sent once available. The natural finish is marked by the most common `stop_reason`, `end_turn`. Given a `response` from `client.messages.create` in Python, this prints the text:

```python
if response.stop_reason == "end_turn":
    for block in response.content:
        if block.type == "text":
            print(block.text)
```